A first-year student has just finished the setup questions on her laptop and worries that her answers were rough guesses. She barely knows her professors yet, and she wonders whether she is now stuck with a weak setup for the whole semester.

The law-student plugin in Anthropic's claude-for-legal GitHub repository addresses this at the end of setup. Its cold-start-interview skill, the about-you interview run with `/law-student:cold-start-interview`, records her classes, bar jurisdiction and learning style in a practice profile, which is a plain text config file. After writing that file, the skill tells Claude to close with a note headed "Your practice profile learns." The note says of the profile: "It gets better as you use the plugins." It then lists ways to adjust it, including asking for a change in words, re-interviewing one part, or editing the file.